`mcpScheduledTaskApprovalLifetimeDays` ("Scheduled-task tool approval lifetime") is an integer key of Claude Desktop on 3P (third-party deployments), with a range of 0–3,650, available since 2.7032.0. It sets the number of days a scheduled task reuses a persistent MCP tool approval before asking again. A value of `0` is off. Left unset, there is no limit, except for folder deletes, which get 30 days. In Code, any allow rule in a user's or a project's Claude Code settings keeps allowing the tool, even at `0`, until the rule is removed. Earlier approvals were usually saved as such rules.